**Q: I started a Slack channel from another channel for some coding work. Does it pick up Claude Tag settings from the original channel?**

Some of them, under conditions. The Claude Tag API (beta, Claude Enterprise organizations only) calls this a code channel, and the channel it was started from is its parent. Settings normally come from three levels: the channel, its workspace, and your organization's Slack defaults. While the parent is a public channel in the same workspace, it becomes an extra level between the code channel and the workspace. The parent passes down only two settings, `instructions` and `environment_id`. A model, guest policy, reply mode or `enabled` value stored on the parent does not reach the code channel.